Local sessions of Claude Code, meaning sessions in Claude Desktop, a terminal, or an IDE on your machine, suit exploratory work with unclear requirements better than cloud sessions do. Figuring out how to solve a problem and investigating different approaches both fall into this category. A local session lets you refine your request as you learn, and the back-and-forth with Claude helps clarify requirements that weren't obvious at the start.